**Q: Okay, the Apollo plugin is installed, but I haven't logged in to anything yet. How do I connect it to my Apollo.io account?**

The Apollo MCP Server, which powers the Apollo plugin, supports OAuth, so you sign in through your browser. The steps are the same in Claude Code and in Cowork. After installation, run:

```
/mcp
```

Select the **Apollo** server and click **Authenticate**. Complete the Apollo.io login in your browser. Once that is done, all of the plugin's commands are ready to use, including `/apollo:enrich-lead`, `/apollo:prospect` and `/apollo:sequence-load`.